**A cleanup went too far, and the clock is running**

While hunting for a runaway process on her Linux workstation, Zanele ended the wrong one: the service that hosts her Claude Code background sessions. Three tasks are still mid-flight.

That service is the supervisor. If it stops, for example because its process was ended from outside Claude Code, background sessions on macOS and Linux stop unless a new supervisor connects within about a minute. Zanele starts a new one from her shell right away:

```bash
claude agents
```

The command opens agent view, the research-preview screen for background sessions, and starts a new supervisor that keeps her sessions running. Had the minute passed first, the sessions would have stopped, but their saved conversations would remain on disk, and attaching or replying to a session would restart it from its saved conversation.